**Briefing: The Tools of the Thumbtack Plugin for Claude**

**What it is.** The Claude marketplace carries a plugin called Thumbtack, presented under the tagline "Find and hire local pros in Claude". It integrates Thumbtack into Claude so that users can take action on home projects. "Pros" is the listing's short word for home service professionals. The listing includes an "Add to Claude" link.

**The tools.** The plugin provides four tools, which the listing names as follows:

- `Search_home_service_pros`
- `filter_home_service_pros`
- `get_reviews_for_pros`
- `get_category_recommendations`

**Patterns in the names.** Only the first name begins with a capital letter; the other three are written entirely in lowercase. Two names share the ending `_home_service_pros` and differ in their verbs, search and filter. The remaining two begin with `get_`, one referring to reviews for pros and the other to category recommendations. The listing gives the names alone, without parameters or individual descriptions.

**What the listing says users can do.** By Thumbtack's account, a user can browse recommendations and then connect with the right pro. The benefit it claims is continuity: moving from planning a project to hiring for it becomes easier, and the user does not have to leave the conversation in Claude to do so.

**In one line.** Thumbtack is a four-tool Claude plugin for finding and hiring local pros for home projects.